**Get Skill Usage (Claude API)**

Get Skill Usage is the Claude API endpoint that reports per-skill usage metrics for an organization. Rows are sorted by skill name by default, and the results are delivered with cursor-based pagination, meaning that a response supplies a cursor for fetching the next page. The endpoint is available to organizations on a Claude Enterprise plan, and the API key that calls it must have the `read:analytics` scope.

```http
GET /v1/organizations/analytics/skills
```